**What `run_team` returns**

`run_team` runs a lead agent with its helpers in the Python Claude Cookbook notebook "Multi-agent teams under latency pressure and budgets" (September 18, 2026) and returns a dict with seven keys. `seconds` is the rounded wall-clock time, `helpers` is the number spawned, `tool_calls` is the total, `usage` breaks tool-call counts down by agent, and `log` is the run's full log. `answer` and `budget` complete the set.

```python
return {
    "answer": answer,
    "seconds": round(clock.elapsed),
    "helpers": len(helpers),
    "budget": budget,
    "tool_calls": total_calls(hub),
    "usage": {agent: dict(counts) for agent, counts in hub.usage.items()},
    "log": hub.log,
}
```